**A session stuck in `pausing` on a self-hosted Claude Managed Agents server**

When a minute has passed and a session still reports `pausing`, the code in its sandbox may still be active. Compromised code is able to freeze the worker and go on running, with the sandbox's network access available to it. On self-hosted Claude Managed Agents, the response is to stop the sandbox yourself, and suspected compromise calls for the same action. Have an administrator's credential and a terminal ready, configured as they would be for pausing an agent.